A user who follows a set of sectors or companies and wants one PowerPoint slide on their recent funding rounds and notable capital markets activity can get it, built on S&P Global Capital IQ data, from a skill in Anthropic's anthropics/financial-services repository on GitHub. That skill is funding-digest, whose title is "Weekly Deal Flow Digest". It ships as part of the partner-built S&P Global plugin and is defined at `plugins/partner-built/spglobal/skills/funding-digest/SKILL.md`.